An IT helpdesk tool has two timed jobs. The nightly one escalates stuck tickets and closes stale ones in the ticketing system. The weekly one builds a summary report and emails it to managers. The developer plans to start both the same way, since both end by touching something outside.

In Claude Managed Agents, the two scheduled deployments should use different starting events in `initial_events`. The nightly job's work is changing records in an outside system: filing, escalating or closing tickets. It should start with `user.message`, because there is no artifact for the grader to score.

The weekly job produces a report, so it starts with `user.define_outcome` and a rubric. A run that produces a report, a dataset or a PR keeps its outcome even if it then emails or posts the result. Scheduled deployments run agents on cron schedules and require the `managed-agents-2026-04-01` beta header.